Two engineers at a concert-promotion agency disagree over a planning spreadsheet. It has one column labelled "Google" for the features that their tour-logistics assistant can use, filled in from what Claude supports on Vertex AI. The agency, however, has chosen Claude Models on Google Cloud (Anthropic managed).

The column describes the wrong offering. Claude Models on Google Cloud (Anthropic managed) is distinct from Claude on Vertex AI, which Anthropic's docs call Claude Models on Google Cloud (Google managed). Feature availability for the Anthropic managed offering is described separately from Vertex AI's.

A Vertex AI entry such as "web search: basic `web_search_20250305` only" is therefore a statement about the Google managed offering, and it shouldn't be assumed to hold, or not to hold, for the other. The fix is two columns, with the Anthropic managed one filled in from that offering's own availability description.